ZDR eligibility in one Anthropic product says nothing about the next. Zero data retention (ZDR) can cover Claude Code under two separate offerings, one tied to the Claude API's Legacy ZDR arrangement and one for Claude Enterprise, each subject to being in place for the organization. By contrast, one product that is not ZDR-eligible at present is Claude for Excel.